Every time a cron schedule fires on Claude Platform on AWS, the new Claude Managed Agents session is created as an IAM role belonging to your AWS account. The platform therefore needs the role's ARN before a scheduled deployment (beta) can exist, and it answers with a 400 error if the agent supplies none. The agent provides it at creation time as `{"type": "aws_role", "role_arn": "arn:aws:iam::123456789012:role/example-role"}`, which is the value of the field `execution_identity`.